Ingrid's architecture firm has planning material saved as files, and she would like to turn it into shared boards in Zoom through a script instead of rebuilding everything by hand.

The Zoom Whiteboard API offers four relevant operations, split between its File and Import tags. The Whiteboard reference in the Zoom plugin, a partner-built Claude plugin in Anthropic's knowledge-work-plugins repository, gives these paths:

```
POST /whiteboards/files
POST /whiteboards/import
GET  /whiteboards/import/{taskId}/status
GET  /whiteboards/{whiteboardId}/files/{fileId}
```

`POST /whiteboards/files` uploads a file for whiteboard import. `POST /whiteboards/import` creates a new whiteboard by import. The third call gets the import status for a given `taskId`, so the script can check on an import. If Ingrid later wants a file back, the last call downloads an imported whiteboard file, identified by the whiteboard's ID and the file's ID.